Marcus, an IT lead at a furniture retailer, reads that a new Claude Code release contains a security fix. The server container that his developers sign in through was built eight months ago, and he has assumed that it picks up fixes by itself.

It doesn't. Operators of Claude apps gateway pin the gateway's version in their own container image. Fixes in new Claude Code releases, security fixes included, reach the deployment only when someone updates that pin and redeploys.

Marcus should update the pinned version in his image and roll it out. A rolling restart loses no gateway state, because replicas are stateless and the new binary migrates the database schema at boot. He should also add the gateway to the same patching cadence that he uses for other services holding production credentials, since the gateway host has the upstream credential.